A contract-review tool caches a long agreement so that follow-up questions stay cheap. After a refusal, its code retries on a different Claude model, and the developer is puzzled to be charged for caching the agreement a second time.

The cause is that prompt caches aren't shared between models: every model has its own. The second model has to write the conversation into its cache, and a write is priced higher than a read.

Fallback credit, in beta on the Messages API under the header `fallback-credit-2026-07-01`, exists for this gap. Send the header on both requests, take the token from the refusal's `stop_details`, and include it as `fallback_credit_token` on the retry. The portion that the first model read from its cache is then charged at the read price. Nothing else is discounted: the refused request and the retry's remaining tokens are billed normally.